`limited` is a network access setting for cloud sandboxes in Claude Managed Agents. On December 15, 2026, the Claude API began rejecting more of the calls that come from sandboxes with this setting. One example is a call that uses another organization's API key or token. The errors reach sandboxes in stages, not everywhere at once.